**What does the request look like to resume a paused turn on a message thread? Do I resend the system prompt and tools?**

Leave both out. With the Claude API's Resumable Messages beta, you send a continue request from the latest paused response, with empty `messages`, the resumption token, and no `system` or `tools`:

```json
{
  "model": "claude-opus-5-6",
  "max_tokens": 32768,
  "messages": [],
  "thread": { "type": "continue", "previous_message_id": "msg_01XFDUDYJgAACzvnptvVoYEL" },
  "resumption": { "type": "enabled", "token": "Er0BCkYIBxgC..." }
}
```

Here `previous_message_id` identifies the latest paused response, and `token` is the resumption token you kept. Two beta headers are needed, `message-threads-2026-08-12` and `resumption-2026-10-08`, and they belong on every request of the thread, not only the resuming one.